**`GET /v1/compliance/apps/sessions/local/{local_session_id}`**

This Anthropic Compliance API endpoint retrieves one local session, the one named by `local_session_id` in the path. The term local session means a session that a user ran on their own computer in a Claude app while signed in with their organization account. The operation is titled "Retrieve a local session".

```
GET /v1/compliance/apps/sessions/local/{local_session_id}
```